An open-source birdsong identification project has a shell step in its GitHub Actions workflow that inspects the branch name and skips the Claude call unless it reads `main`. The maintainers would prefer that Anthropic's side decide which runs get access.

Workload Identity Federation (WIF) handles this in the `match` object of a federation rule. The rule binds an issuer, here GitHub Actions registered as an OIDC identity provider, to a service account, the non-human identity that minted tokens act as. JWTs have to satisfy `match` to mint a token, and the object can pair a `subject_prefix` with `claims`:

```json
{
  "subject_prefix": "repo:my-org/my-repo:ref:refs/heads/main",
  "claims": {"repository_owner": "my-org"}
}
```

These values let deploys from the main branch of `my-org/my-repo` act as the rule's target service account. In Python, the object is the `match` argument of `client.organization.federation.rules.create(...)`, an Admin API call that requires an `org:admin` OAuth token.